An events company imagines a hands-off assistant that plans conferences: a hosted agent, packaged know-how for building schedules, a hookup to the firm's MCP server for venue data, and code that calls tools in a loop. Its account reaches Claude through Amazon Bedrock's `bedrock-runtime` endpoint.

The four Claude Platform features behind that plan are all unsupported on this endpoint: Claude Managed Agents, Agent Skills, the MCP connector and programmatic tool calling. The last three are grouped as agent infrastructure.

What remains is the Messages API with tool use, including the Bash, Computer use, Memory and Text editor tools, so the developer can run the agent loop in the company's own code. Claude Platform on AWS is an Anthropic-operated alternative with AWS Marketplace billing and typically same-day feature access, and each feature's availability there should be checked before switching.